A `user.message` event sends a message to a Claude Managed Agents (beta) session. In a session with async tools, the API rejects it with status 400 if the session is at `requires_action` and the same request also has a `user.interrupt` or `user.define_outcome` event. The fix depends on the extra event. Send the interrupt in its own request, and answer the calls before you define an outcome.